`DISABLE_PROMPT_CACHING` is the environment variable that switches off prompt caching in Claude Code for all models. Prompt caching lets the API reuse the part of a request it has already processed and bill that re-read at the cached token rate. When an administrator places the variable in managed settings, caching is off for the entire organization:

```json
{
  "env": {
    "DISABLE_PROMPT_CACHING": "1"
  }
}
```

Without caching, the API reprocesses the full conversation history on every turn, so Claude Code becomes slower and less cost-efficient.